The `CLAUDE.md` of `anthropic-sdk-typescript` requires that a retry loop inside a helper, meaning hand-written public code built on the generated client, follow the same rules as the client itself. Under those rules, HTTP 408, 409, 429 and 5xx responses are retryable, the delays between attempts have jitter, and those delays are capped.